# What admins see of Claude Tag conversations

Claude Tag is Claude working inside a team's Slack channels, with accounts that an organization Owner gives it to the team's tools. Anyone in a channel can mention `@Claude` to hand it a task. Neither Slack nor the organization's Claude Tag admin settings has a page that shows admins the individual messages people send Claude.

Two reporting pages exist, and each covers something other than message text.

The analytics page, at https://claude.ai/analytics/claude-tag, is about cost. It breaks spend down by channel and by kind of work. An admin who opens it can compare what `#launch-week` spent against `#platform-eng`, but cannot read what anyone typed to Claude in either channel.

The **Activity** page sits in Claude Tag admin settings and is available to Owners. It lists three kinds of record: scheduled work, memory files, and network events. The requests that people wrote to Claude are not among them.

The absence of such a page does not hide a channel conversation. Claude does its longer work in Slack threads, and a thread where Claude works can be read by everyone in that channel. An admin who belongs to the channel reads it the same way any other member does. When Jordan asks Claude in `#launch-week` what is still open for the launch, the question, Claude's checklist, and the final status summary are visible to all members of `#launch-week`, including any admins among them.